`auto_stop=False` in Python, or `AutoStop: param.NewOpt(false)` in Go, tells the work poller of a Claude Managed Agents self-hosted environment not to post a stop signal. With auto-stop left on, the poller posts that signal after its iterator exits. Turn it off when the container launched for the work item owns the stop call.

```python
async for work in client.beta.environments.work.poller(
    environment_id=environment_id,
    environment_key=environment_key,
    auto_stop=False,
):
    ...
```